**Finding what needs you among background sessions**

To learn how many Claude Code background sessions are awaiting input, working, or completed, read the count line at the top of the screen. To find a particular one, look in the groups labeled Needs input, Working, and Completed, where every row carries a name, the latest status or question, and a time. To describe a new task, type in the input at the bottom, where the keyboard hints also appear. All of this is agent view (`claude agents`), whose layout may still evolve during its research preview.